# "We have no eval yet. Can we still cut our Claude API bill?"

Yes, within limits that depend on the kind of change. Claude API cost levers come in two kinds. *Free wins*, such as prompt caching, token hygiene and batch processing, lower spend without lowering output quality. *Tradeoffs*, meaning effort, budgets and model choice, exchange cost for intelligence.

**Can we ship free wins without any outcome check?**
You can apply them and measure cost alone, as long as the report says that only cost was measured. A person can gate them by comparing a handful of real answers from before and after the change.

**If the spot-check looks fine, can we lower effort as well?**
No. A manual review of a few answers gates free wins only. Without an outcome check, a tradeoff remains a written proposal and is not applied.

**Is an effort sweep pointless for us, then?**
It is still worth running. Use the same matrix of configurations that an eval-backed sweep would use, drop the pass-rate column, and report each task's outputs at every effort setting next to each other. That layout is what a person needs to judge quality directly. Do not make up a grader to fill the empty column.

**We have an eval, but only for our chat endpoint. Does it cover the summarizer?**
It does not. An eval validates only the paths it exercises. On the summarizer, a free win is measured on cost only, and a tradeoff waits as an unapplied proposal.

**Our app records no usage data. Where do the cost numbers come from?**
Start by logging `response.usage`. That change is a free win in its own right, and when the usage and cost reports are unavailable it becomes the measurement channel for every lever that follows.